# Code review: a `change_risk` classifier for Claude Approvals

This review covers a custom classifier for Claude Approvals, which is in public beta on Team and Enterprise plans. A classifier answers a question about a pull request so that an approval rule can use the answer. The author also plans to list `code` and `comment` under `tools`.

```yaml
# .claude/classifiers/change_risk/def.yml
version: 1
description: "How risky is this change to ship?"
model: opus
prompt: |
  Rate how risky this change is to ship.
  high: it touches sign-in, billing or a data migration.
  medium: it changes behavior a user can see.
  low: anything else.
outputs:
  risk: { type: ordinal, values: [low, medium, high] }
```

**On the missing `budget`.** Without one, a run's cap is $10. Adding `budget: { cost: 5 }` stops a run when its estimated spend hits $5, though the billed amount can exceed that.

**On `model: opus`.** If cost is a concern, switch to a lower-cost model such as `sonnet`.

**On `code`.** It supplies read-only copies of files at the pull request's head and on the default branch. Don't write a prompt that counts on those copies including `CLAUDE.md`, `AGENTS.md`, `.claude/`, `.mcp.json`, or names ending in `.pdf`, which are among the files withheld.

**On `comment`.** The session's GitHub access stays read-only. The run records its request, and Approvals can post the one comment, of up to 5,000 characters, afterward.

**On trusting `low`.** The run reads text written by the pull request's author, who can try to steer the rating. For paths that matter, ask for a person in a rule that reads no classifier.